"What do I actually have to hand over?" A developer at a public library system asked this while planning an agent that tidies catalog records. His notes mixed prompt wording, tool choices and machine setup in a single long file.

For Claude Managed Agents, the hosted agent whose loop Anthropic runs, the developer supplies two configurations. The first is the agent config: tools, skills, model and system prompt. It is reusable and versioned. The second is the environment config, which defines the sandbox and is reusable across agents.

He can therefore split his file in two. The cataloging instructions, tool choices and model go in the agent config, and the sandbox setup goes in the environment config. Each run that uses them is a session.